`scripts/evaluation.py` is the evaluation harness provided with Anthropic's mcp-builder skill. It tests an MCP server against an evaluation file of questions and answers. Setup has two steps. Dependencies are installed from the requirements file:

```bash
pip install -r scripts/requirements.txt
```

They can also be installed manually:

```bash
pip install anthropic mcp
```

After that, the API key is set as an environment variable, with the placeholder replaced by a real key:

```bash
export ANTHROPIC_API_KEY=your_api_key_here
```